**Q: Which setting makes a Spring AI WebFlux MCP server use Streamable HTTP?**

Set the `spring.ai.mcp.server.protocol` property to `STREAMABLE`:

```properties
spring.ai.mcp.server.protocol=STREAMABLE
```

The property applies to an HTTP-based Model Context Protocol (MCP) server written in Java with the Spring AI WebFlux starter. The `starter-webflux-server` example in the spring-projects/spring-ai-examples repository is such a server, and this setting serves it over Streamable HTTP.

It is a different property from `-Dspring.ai.mcp.server.stdio=true`, which is passed when launching the STDIO weather server's JAR. The logging rules differ too. An HTTP-based server can log to standard output, because that doesn't interfere with HTTP responses, whereas a STDIO server must never write to stdout.